**What text appears in an Anthropic Sandbox Runtime violation**

When the Anthropic Sandbox Runtime library records a violation, several strings are involved, and each follows its own rule.

The *attribution key* is the label under which a violation is stored, either a caller-supplied `commandId` or the wrapped command. It is the only string cut to 100 characters. Its carriers are writable from inside the sandbox, so a key may turn up that no invocation of the current process ever registered. Such a key is reported in sanitized form and cut to that same length.

The *reported command* is the `command` value on each violation, and it is also the text that `ignoreViolations` command patterns are matched against. As of v0.0.76, an invocation wrapped without a `commandId` reports its whole command, where the first 100 characters were used before. An ignore pattern can therefore only suppress more than it once did. A caller that executes a wrapper string, for instance `source <snapshot> && eval '<cmd>'`, should supply the represented command to `wrapWithSandbox` as `commandText`, in the form `{ commandId: invocationId, commandText: rawCommand }`. Patterns and reports then use that text.

The *deny reason* comes from the ask callback, the function that rules on hosts no network list decided, and it is cleaned before it is stored. Every run of control characters (line breaks and tabs among them) or invisible characters (zero-width characters and bidi controls) turns into a single space, `<` and `>` are removed, and both ends are trimmed. The limit is 500 characters, counted in UTF-16 code units as `String.prototype.length` counts them. An emptied reason falls back to `user denied`. One line of plain text is the advised form.